# Easily confused: claude.ai, Claude Platform, and Claude on third-party platforms

Two of these names share the word "platform", and newcomers often open the wrong one. They serve three different audiences.

**claude.ai is for chatting.** People start chats there and get back to earlier ones. It is also where an account is created: a new user selects **Continue with Google** or types an email address, then follows the prompts to finish registering. Claude for Government users are the exception, since their agency's administrators set up access for them.

**Claude Platform is for developers using the Claude API.** Located at platform.claude.com, it is the place to manage API access, usage, and billing.

**Claude on third-party platforms is for organizations that want Claude to run through their own cloud provider.** Users get the full Claude Desktop experience, with Cowork (handing Claude a goal on the desktop) included. Model inference goes through Amazon Bedrock, Microsoft Foundry, Google Cloud's Agent Platform, or a gateway the organization operates.

Check your understanding:

1. A developer needs to review API billing. *Answer: Claude Platform.*
2. A company wants Claude Desktop with inference through Amazon Bedrock. *Answer: Claude on third-party platforms.*
3. A student wants to reopen yesterday's chat. *Answer: claude.ai.*
4. An IT team runs its own gateway and wants staff to have Cowork through it. *Answer: Claude on third-party platforms.*